A small team behind a real estate listing tool is drawing up its on-call rota. Does someone have to carry a pager overnight in case Anthropic flags misuse? For Enterprise Frontier Safeguards (beta), the answer turns on whether the company confirmed the program requirements when it accepted the terms.

If it confirmed them, it has 48 hours to respond to Anthropic's alerts and 7 days to report back. A company that applied in the Verification Portal must also keep its security contact reachable 24/7 for these alerts.

If it didn't confirm them, Anthropic asks for no round-the-clock coverage, and the time to respond is measured in days, not hours. Routing alerts to a queue that somebody looks at each working day fits that case.

Either way, Anthropic expects these flags, called Safety Cases, to be rare.